The trigger for a breadth pass in eval hill-climbing comes from categorizing a stalled loop's remaining failures by root cause. It is met when the results for the Claude-powered app show a dozen dimensions, each contributing at most 2 failures, and none of them has coverage in the artifact being tuned. A breadth pass adds minimal coverage for all those dimensions in one round. Under these conditions that one round covers more ground than the serial loop, which makes one change per round, will cover in ten.